**Q:** I've always clipped long command results myself before the model sees them. With Claude Managed Agents, if a grep over a giant repo returns a wall of text, is the overflow lost?

**A:** Nothing is lost, and the platform handles it for you. In Claude Managed Agents (beta), a tool output longer than 100,000 characters, which is about 25,000 tokens, is automatically written to a file in the sandbox. In place of the whole result, the model gets a truncated preview along with the path to that file. The full content stays readable there, so the agent can open the file when the preview isn't enough.